`evaluated_permission === "ask"` on an `agent.tool_use` or `agent.mcp_tool_use` event means that Claude Managed Agents has paused the tool call until the client decides. Two permission policies produce this value: `always_ask`, and `auto` when no determination was made for the call. A TypeScript event loop can test for it on both event types together.

```typescript
case "agent.tool_use":
case "agent.mcp_tool_use":
  if (event.evaluated_permission === "ask") {
    // Paused for your decision (always_ask, or auto with no determination)
  }
  break;
```